**We've wired three vendors' tools into our Claude API app. Whose retention terms apply to the data those tools process?**

Look to each vendor. Legacy zero data retention (Legacy ZDR) is an arrangement about what Anthropic stores, and data processed by third-party websites, tools, or other integrations is not covered by it. That holds even when the Claude API requests themselves use eligible features and are fully within the arrangement. Review the data handling practices of all three services one at a time. Some third parties may have similar offerings of their own, so it is worth asking each vendor, but don't assume that one exists because your organization has Legacy ZDR with Anthropic.